Lena coordinates events for a trade association. On Monday, three colleagues agreed in the hallway to move the gala to a smaller venue. On Wednesday, the team's AI agent drafted a seating plan for the old hall. Lena's workaround has been to brief the agent again by hand whenever she notices a gap.

The practice she needs comes from Claude Academy's course "Building Effective Human-Agent Teams": work in public and give agents broad context. The course states the reason directly: "For an agent, if it isn't written down and accessible, it doesn't exist."

Both conditions matter. The venue change has to be written down, and it has to sit somewhere the agent can reach. A hallway agreement fails the first test, and a note in one person's private notebook fails the second. Lena records such decisions in the team's shared working space.